**Q: My Node service restarts on every deploy. We're pinned to version 0.2.x of the TypeScript Agent SDK and use the V2 sessions. Does Claude lose the conversation each time?**

It doesn't have to. The V2 session API, an experimental interface built on separate `send()` and `stream()` calls, let you pick a conversation back up later if you had kept the session ID from an earlier interaction. Application restarts were one of the two cases this served, the other being long-running workflows. Store the ID somewhere that outlives the process and hand it to `unstable_v2_resumeSession` after the restart.

Plan a migration as well. V2 is no longer supported: 0.2.x is the last line that includes it, and TypeScript Agent SDK 0.3.142 removes it. On current versions you continue a saved session through `query()` with `options.resume`.